Names and visuals both need checking before a partner launches a developer tool on Claude Managed Agents, which is in beta. On the visual side, the reviewer looks for anything that imitates Claude Code, including ASCII art carrying its branding, and removes it. On the naming side, the reviewer replaces any "Claude Code" or "Claude Code Agent" label, for example with the permitted "Claude Agent". These checks correspond to the Claude Code entries that the branding guidelines mark as not allowed.